**Questions and answers: leadership in Canto's agent transformation**

These answers summarize what Wain Kellum, CEO of the digital asset management software company Canto, told Anthropic about leading a shift to agents built on Claude.

**Does the CEO need to be hands-on?**
Kellum strongly believes so. He holds that a leader today has to become a builder, and that transformation only happens if the CEO leads from the front.

**What did he build?**
A simple app came first. He then wanted a version on the Apple App Store with Apple Health integration, which became its own project. As a non-engineer, he relied on Claude Design, Claude Code, and a browser sidebar for the web server, database server, and Apple developer tasks.

**What did he tell employees?**
He made it a key theme that everyone's job description had changed, and that without each person evolving they would not be competitive in the workforce of the future. He also booked time with high-usage employees to work out the specific benefit of what they had built, and wins with a great ROI or a better outcome were celebrated across the company.

**Who is accountable for the change?**
The Chief People Officer, who was also given the role of Chief Transformation Officer because Kellum sees this as primarily a people transformation. She works with functional leaders to reach an agentic operating model by aligning people, process and technology.

**How did Canto choose where to start?**
It imagined having purchased nothing but the customers and their ARR (annual recurring revenue), then asked what it would build for an agentic operating platform from day one. The exercise yielded a long build list and exposed skill gaps. Individuals built some agents, functions built others, and the AI Ops team took on the biggest bets.